**Timeline: the fictional INC-2042 thread in Anthropic's On-Call Kit**

Anthropic's `anthropics/oncall-kit` repository on GitHub, a reference implementation for putting Claude in a team's incident channel, contains a file at `test-fixtures/corpus/threads/INC-2042.md`. Its heading reads "INC-2042 — 2026-07-05 (FICTIONAL — test fixture)". The events below are made up for the fixture, and no real outage lies behind them.

The thread has two voices, a bot named alerts-bot and a responder named Kai Chen, and it runs for six messages.

1. **Alert.** At 10:10 on 2026-07-05, alerts-bot reports that the `deploy-lag` alert is firing and points readers to the #ci-alerts channel.
2. **Acknowledgement.** Kai Chen replies "on it."
3. **Investigation.** The responder lists three checks: looking at the error rate by release tag, diffing the release against the previous one, and checking canary results in the pipeline.
4. **Root cause.** The finding is stated in one line: "root cause: deploy lag: migration contention."
5. **Fix.** The remedy is shorter still: "fix: reordered."
6. **Resolution.** A message stamped `[+27m]` closes the thread with "metrics back to baseline. resolving."

Only the opening alert carries a clock time. The acknowledgement has the date alone, the three middle messages have no stamp, and the last uses a relative offset. The file is Markdown and opens with two comments, a 2026 Anthropic PBC copyright line and the license identifier `Apache-2.0`.